**Lucid connector: sharing, export and comment tools**

The Lucid connector, which lets Claude work with a user's Lucid documents, lists tools for sharing, exporting and comments in its Claude marketplace entry:

- `lucid_create_document_share_link`
- `lucid_export_document_as_PNG`
- `lucid_fetch_item_image`
- `list_document_threads`
- `list_document_thread_comments`

The first three names begin with the `lucid_` prefix, while the two thread tools do not carry it.